At a furniture retailer, approvals for an inventory agent go through a separate backend, which sends the decision to the agent's process as a signed HTTP POST. Sofia, who maintains it, needs an identifier that ties each reply to the right pending question.

That identifier is `requestId`, an option passed to the `canUseTool` permission callback in the TypeScript Agent SDK. A permission request travels as a `control_request` envelope, and `requestId` is that envelope's `request_id`. Any `control_response` (the reply) that the application sends outside the SDK must echo this value so the Claude Code process can match the reply to the request. `toolUseID` is a different value that identifies the tool call within the assistant message.

`requestId` requires Claude Code v2.1.199 or later. Once her backend has sent the response, the callback returns `null` so the SDK skips writing its own.